**Answering Claude's interview questions**

In "Let Claude interview you," a lesson of the beta Claude Academy course AI Fluency for Scientists, Claude asks about your work and you respond to one question at a time. You may type or speak your replies. Keep them quick, since rough answers are fine. One limit applies throughout: stay within your sharing rules, the rules you set for what data you are comfortable giving an AI.